An aquarium-care assistant gives Claude a Java class for working out feeding amounts. The class has a `public` counter used for debugging, which Claude shouldn't fill in, and a `private` tank volume, which Claude should. The developer is about to write a second, stripped-down class just for the tool.

Two annotations remove the need. The Anthropic Java SDK generates a JSON schema for a tool's parameters from the class passed to `addTool()` on the beta `MessageCreateParams` builder. `@JsonIgnore` takes a `public` field or getter method out of that schema. `@JsonProperty` brings in a field or getter method that isn't `public`.

```java
static class FeedingAmount {

    public String species;

    @JsonProperty
    private double tankLitres;

    @JsonIgnore
    public int debugCount;
}
```

After `.addTool(FeedingAmount.class)`, the schema includes `species` and `tankLitres` and leaves out `debugCount`.